Finding the right place to make an edit is hard for support staff who do not know an evolved codebase the way its engineers do. At Gumroad, which had chosen Claude 3.5 Sonnet, Claude pointed them to the files and sections needing changes with what one supporter called good accuracy ("quite accurate"), saving them a lot of time. That supporter, quoted in Anthropic's case study, was Vatsal Kaushik of Gumroad's customer support team.